**Q: My test asserts that the file ID on a new Managed Agents session equals the ID I uploaded, and it fails every time. Did the API mount the wrong file?**

No, the assertion is wrong. When Claude Managed Agents creates a session with a file resource, it makes a session-scoped copy of your upload, and that copy has its own `file_id`. In TypeScript:

```ts
const uploaded = await client.beta.files.upload({ file })
const session = await client.beta.sessions.create({
  /* ... */
  resources: [{ type: 'file', file_id: uploaded.id, mount_path: '/data.csv' }],
})
// session.resources[0].file_id !== uploaded.id
```

So `uploaded.id` identifies the original file, and `session.resources[0].file_id` identifies the copy belonging to that session. Expect the two values to differ, and track them separately if your code needs both.